Having finished analyzing how AI affects architecture teaching, Ines wonders what comes next and whether she should involve the two colleagues who share her design studio. Until now she has worked through the material on her own.

In Claude Academy's course on teaching AI Fluency, the lesson that follows "AI's impact and your discipline" is the point at which she should bring them in. That next lesson focuses on applying disciplinary knowledge to make the AI Fluency Framework specific to a field. Educators work with colleagues to develop discipline-specific applications of the framework's 4Ds.

Ines can therefore invite her studio colleagues before she starts it. The three of them will draw on their knowledge of architecture to work out how the 4Ds apply in their own subject.